**Neither reasoning block outlasts the tool loop**

In one turn, Claude may reason, call a tool with `tool_use`, read the result, reason again and reply in text. That leaves two thinking blocks. When the user then sends text, some models lose both at the same moment rather than retaining the later one. These models keep only the turn in progress and strip all earlier thinking once a user message other than a tool result arrives. In the Claude API, Claude Haiku 4.5 has this default, as do Claude Sonnet 4.5, Claude Opus 4.1, Claude Opus 4 and Claude Sonnet 4 on platforms where they remain served.